**Q: What layout problems is Claude told to look for when it reviews a strip profile slide?**

Anthropic's fsi-strip-profile skill (investment-banking plugin, anthropics/financial-services) requires a visual review of each rendered slide with four checks. They cover text overlap among labels, bullets and titles; text cut off at boundaries; charts that leave their containers or hide axis labels; and content bleeding from one quadrant of the slide into another.

It also lists specific issues to check on every page. These include table rows colliding with text below them, x-axis labels cut off at the bottom, long bullets wrapping into adjacent content, titles overlapping the content below, legends overlapping chart elements, and footer or source text colliding with the main content.